**Q: Claude Code's `/cost` shows list price. We pay negotiated rates. Fix?**

Use the `modelPricing` managed setting. It makes Claude Code use your organization's contracted rates instead of list price, and it applies in three places: the `/cost` command, the status line and telemetry. With the setting in place, the figures in all three reflect the prices your organization pays for the models. Note that `modelPricing` is a different setting from `modelPicker`, which Anthropic announced in the same changelog entry. The `modelPicker` setting decides which models developers see under `/model`, while `modelPricing` decides which rates the cost figures are based on.